The director of a food bank has five minutes before a board meeting and needs a plain verdict on how well the organization's website does in search, without wading through tables.

That verdict comes first in the output of the `/seo-audit` skill, which ships in Anthropic's marketing plugin (anthropics/knowledge-work-plugins). The skill tells Claude to open the audit with an executive summary of 3-5 sentences on overall SEO health. The summary highlights three things: the site's biggest strength, the top 3 priorities that will have the most impact, and an overall assessment. That assessment is one of "strong foundation", "needs work" or "critical issues".

Because the summary opens the report, ahead of the keyword table, on-page issues, content gaps, technical checklist, competitor comparison and action plan, the director can read those few sentences alone and pass the detail to her communications volunteer.